A person who wants to hand actual work to Claude, rather than only hold a conversation with it, is describing the purpose of Claude Cowork. Delegation is the central idea of the product as taught in "Introduction to Claude Cowork", a course on Claude Academy. The course sums up its material in one line, that Cowork extends past chat so that real work can be delegated, and treats its other topics as resting on that point.